**Where does Docker Compose keep the CA we gave our tunnel, and do the old files survive when I put new ones there?**

They live in `data/own-ca/`, and they don't survive. For a Claude Enterprise MCP tunnel on Docker Compose, this command overwrites them and then runs setup. Run it from the deployment directory, on the first host if you added hosts, with `/path/to` pointing at the new CA:

```bash
sudo install -m 0400 -o 65532 -g 65532 /path/to/ca.crt /path/to/ca.key data/own-ca/ &&
  docker compose run --rm -T setup
```

Before the first run, and only then, print the old certificate with `sudo cat data/own-ca/ca.crt` and store it in your secrets manager alongside the old `ca.key`. Hold on to both until the old CA is revoked, because going back requires them.